Each business question a brand asks calls for a suitable analytical approach. In the agent system that the ecommerce company Triple Whale built with Claude at its core, one component is responsible for working out the best analytical strategy for every such question. Anthropic's case study of Triple Whale names this Claude-powered component the Step Planner.